Elena has finished her settings file and wants to start Claude Code with its tools, hooks, and MCP servers confined. The tool for this is the sandbox runtime, a beta research preview, installed globally with npm:

```bash
npm install -g @anthropic-ai/sandbox-runtime
```

The install prefix must lie outside every path her settings allow writes to. With the settings file in place, she changes into her project directory and runs:

```bash
srt claude
```

Claude Code then starts inside the sandbox, bound by the filesystem and network limits she configured. Elena also runs a small MCP server on its own for testing. The `srt` command isn't tied to Claude Code: she can use it to sandbox standalone MCP servers or other helper processes too.